Changes to a Bundle's domain entries in Claude Tag take about a minute at most, roughly speaking, to reach Slack threads, and they aren't limited to new conversations. Threads that were already open receive them along with threads that start later, so work in progress is affected. Domain entries are the rules that allow or block Claude's network requests to particular hosts. They can be changed with the Claude Tag API, a beta available to Claude Enterprise organizations only.